**Honoring a user deletion request in memory history**

A user asks for their information to be removed, and that text sits in an old snapshot inside a Claude Managed Agents memory store (beta). The content has to disappear, yet the record of who changed the memory, and at what time, should survive. Redact does exactly this to a historical memory version, and it serves leaked secrets and PII equally well. If the snapshot is still the latest version of a memory that exists, redact can't target it. Write a newer version or delete the memory beforehand.